Suppose an agent built on the Claude API should start discarding old tool results once its context passes 30,000 input tokens, hold on to the four newest results, and free no fewer than 10,000 tokens each time. Those three wishes map to `trigger`, `keep` and `clear_at_least` on the tool-result clearing edit, `clear_tool_uses_20250919`. Note that `keep` uses the unit `tool_uses` while the other two use `input_tokens`. The request also carries the beta name, as in this Python fragment:

```python
context_management={"edits": [{
    "type": "clear_tool_uses_20250919",
    "trigger": {"type": "input_tokens", "value": 30_000},
    "keep": {"type": "tool_uses", "value": 4},
    "clear_at_least": {"type": "input_tokens", "value": 10_000},
}]},
betas=["context-management-2025-06-27"],
```